**Q: Startup here. Our app puts Claude in front of our own users. Do we just ask Anthropic to switch on Access Transparency like other customers do?**

Not by request. Access Transparency, the Compliance API record of human access to covered content by Anthropic personnel, is not available on request for platform deployments, meaning platforms that serve Claude to their own end users. Attaching a customer-managed encryption key (CMEK) can turn it on, though. One case is handled differently: if you offer Enterprise Frontier Safeguards to your customers, follow Anthropic's separate guidance titled "When and where Access Transparency turns on" instead. In either situation, contact your Anthropic account representative and walk through your use case with them.